**Q: As I understand it, connectors can't join an OAuth app review that's underway, and app approval covers them anyway. Correct?**

Neither part holds for Signing in with Claude (beta). While the app is in review, **Submit for review** under **Connectors** on its **Settings** tab in the Claude Console might be available. Use it from your default workspace to add tested connectors to the same review, and show your sign-in button to everyone once the app is **Active**. Anthropic can also approve the app without approving a connector, so check each connector's status in the **Sign-up with Claude** column. An approved connector reads **Test link only** until Anthropic turns on its **Continue with Claude** dialog box.